**A colleague told me that anything in beta on the Claude API is shut out of zero data retention. Does that rule out the automatic summarizing feature for long conversations?**

It doesn't. That feature is threshold compaction, in which the Claude API summarizes older context once a request's input tokens reach a threshold you set. Although it is in beta, threshold compaction is eligible for zero data retention (ZDR). The eligibility has a caveat: restrictions apply to Covered Models, so check whether your model falls in that group. HIPAA is a separate status, and there the answer is no: threshold compaction is not HIPAA eligible.